**Our export job gets a 403 with `organization_compliance_restricted` when reading remote session messages. We assumed it was transient and added exponential backoff. Is that right?**

No, backoff won't clear it. The Compliance API endpoint `GET /v1/compliance/apps/sessions/remote/{claude_remote_session_id}/messages` returns 403 with `error_code` set to `organization_compliance_restricted` inside `error.details` when compliance settings don't allow remote sessions to be read through the Compliance API. The restriction can come from either side: the organization that the session belongs to, or the organization of the key making the call. A retry does not help until those settings change, so have the job check `error.details` for this code and stop retrying when it appears.